**Q: What happens in self-hosted Claude Managed Agents when a safety classifier declines a request? Does the turn just stop?**

It depends on the inference provider. With `anthropic` (the Claude API), a different Claude model can answer the declined request. This is called server-side fallback, and your server asks for it by default. The exception is an agent that pins its inference region with `inference_geo`, for which the server doesn't make that default request.

You don't select the substitute. Anthropic picks the fallback model, and it might be less capable than the one the agent names.

With `bedrock`, `vertex`, `foundry`, or `gateway`, the declined request ends the turn with a refusal.